Home folders, including other users', and mounted volumes can be made invisible to sandboxed shell commands in a Claude Desktop Code session, and user approval of a command doesn't reveal them. This requires a running sandbox from `allowedEgressHosts` or `allowedWorkspaceFolders`. Listing `~` or `/Users` as an allowed root leaves the home directory readable, since that root is or contains it; subfolders of home are the entries to list instead. The key doing the hiding is `blockReadsOutsideWorkingDirectories` (Claude Desktop 1.46388.1 and Claude Code v2.1.257, or later).